**Q: I added a permission to my Zoom app a few minutes ago. I'm guessing I have to go through authorization again before it counts?**

Correct. The OAuth runbook in the partner-built Zoom plugin for Claude, found in the anthropics/knowledge-work-plugins GitHub repository, says to re-authorize after scope changes. Scopes are the permissions you're describing.

Re-authorizing is one of three items in the runbook's check on scope and app type alignment. The first is to verify that the required scopes are actually added to the Zoom app. The second is the re-authorization after any scope change. The third is to ensure that the app type supports the behavior you're requesting. The runbook's decision tree gives the matching fix for missing scopes: add the scopes and re-authorize.